Suppose schema-constrained rankings from Claude Sonnet 5.5 keep coming back less accurate than expected because the model answered without thinking. With adaptive thinking on, a developer can respond through the prompt or through a setting. The prompt route ends the system prompt with the sentence "Think the problem through before you answer." The setting route raises effort, the control over how much the model thinks, accepting a larger output token count than `high` in exchange for the best accuracy on these structured outputs tasks. That level is `xhigh`, and it needs no extra prompt line.